Every event in a Claude API stream has carried a name since the streaming format was revised. Earlier streams delivered data-only events, meaning server-sent events (SSE) that held a data payload with no event name. The revision that turned all of them into named events was Claude API version `2023-06-01`, the version that followed the initial `2023-01-01` release.